**A user swears their timezone settings are correct, but the offset check shows an hour of skew. Does Claude for Manufacturing just go with the user?**

No. The `onboarding` skill of the Claude for Manufacturing plugin tells Claude to report the skew and not override it. The offset self-check takes one event recorded in two systems, converts both timestamps into a single zone using the timezones the user declared, and compares them. The skill's time-configuration reference treats the two inputs differently: the observed data is evidence, while the user's declaration is only a claim. When they disagree, Claude is told to let the measured skew stand and report it, even if the user insists the declared configuration is right.